A first-time founder funding his company from savings must work out how to record who owns what share of it, and he has no one to ask. Anthropic's "The founder's playbook: Building an AI-native startup" cites exactly this kind of question: how to structure a cap table, what a defensible product roadmap looks like, and what belongs in an enterprise software contract. Such questions, it says, all used to have the same answer, which was to find someone who knows. For a bootstrapped or pre-seed founder, that could mean time spent gathering knowledge instead of building, or possibly burning a chunk of early capital on a consultant. The playbook's alternative is what it calls conversational intelligence and research, framed as an "on-call expert for every domain", with AI available for questions across every conceivable domain.